A startup runs a meeting-notes assistant that posts summaries to each customer's Slack workspace. Its Java backend needs somewhere to put those logins so the agent's sessions can use them. Claude Managed Agents, a beta feature, offers vaults for this: a vault holds the credentials for MCP servers, and sessions attach it by ID.

With the Anthropic Java SDK, the backend creates one through `client.beta().vaults().create` and gives it a display name:

```java
import com.anthropic.models.beta.vaults.VaultCreateParams;

var vault = client.beta().vaults().create(VaultCreateParams.builder()
    .displayName("Alice")
    .build());
System.out.println(vault.id()); // "vlt_01ABC..."
```

The returned ID begins with `vlt_`. That value is what the backend later passes when adding credentials to the vault and when attaching it to a session with `addVaultId`.